**Q: What should my handler do when Zoom Smart Embed sends an event type it doesn't recognize? Throw?**

Log it rather than throw. The guidance in the Smart Embed Event Contract, from the partner-built Zoom plugin for Claude in Anthropic's knowledge-work-plugins repository, reads: "Route unknown event types into structured logs, not hard failures."

Suppose a handler knows the 12 core event types in the contract, such as `zp-call-ended-event` and `zp-sms-log-event`, and then receives a type outside that list. It should write a structured log entry for the event instead of failing. The contract lists this resilience practice next to a related one for fields, which is to keep a permissive parser for new optional fields.